Whether Legacy zero data retention (Legacy ZDR) is already in place determines how much a single Claude Platform application covers. With it, the application extends to an exemption for using Covered Models, meaning models that require data retention, under Legacy ZDR. Without it, the exemption is not included. Enterprise Data Controls is covered on Claude Platform in either case. All of this travels in the one application for Enterprise Frontier Safeguards (EFS), which is in beta.